**Does opening a chat boot a virtual machine every time? And is it a different VM from the one tasks run in?**

No on both counts. With advanced file analysis on (the feature that lets Claude run code against attachments), Chat in Claude Desktop on third-party (3P) uses the same isolated local virtual machine (VM) that tasks use. For Chat, the VM starts only on the first analysis call, or at the start of a turn that has files attached. With the feature off, it's never started for Chat.

Sharing the VM doesn't mean sharing capabilities. Chat's execution environment is intentionally narrower than a task's sandbox, and each command runs independently.